The `managed_agents/example_data/gate` folder in Anthropic's claude-cookbooks GitHub repository holds the sample data for an example titled "Gate, expense approver". It contains a `policy.yaml` file, which is the policy the agent applies, and twelve sample receipts stored in `inbox/receipts.jsonl`. Both are used by `CMA_gate_human_in_the_loop.py`. The example is part of the cookbooks for Claude Managed Agents, Anthropic's hosted runtime for stateful, tool-using agents.

```
managed_agents/example_data/gate/
  policy.yaml
  inbox/receipts.jsonl
```